A performance engineer at a game studio is profiling an internal build assistant written with the TypeScript Agent SDK. He suspects that part of each turn's delay passes before anything is sent to the API, and he has been considering a local proxy just to note when the request leaves.

The SDK already reports that interval. On `SDKResultMessage`, the final result message, `time_to_request_ms` is the time in milliseconds from the start of the turn until Claude Code sends the API request.

```typescript
function logLeadTime(message: SDKResultMessage) {
  if (message.subtype === "success") {
    console.log("ms before request:", message.time_to_request_ms);
  }
}
```

The field is optional and present on the success arm only. It requires Claude Code v2.1.162 or later. The SDK version tracks the Claude Code version it bundles, so he needs an SDK release with the same patch number, 162, or later.